An advertisement may not say or imply that the SEC approved or reviewed any performance calculation. Nor may it display gross performance by itself or more prominently than net: the net figure has to be at least equally prominent and must use a matching time period and methodology. Both requirements belong to the performance advertising part of the SEC compliance checklist used by the compliance skill in Anthropic's Claude for Financial Advisors plugin, which presents the rules as they stood in July 2026.